Request attribution on the Claude API follows the calling organization. Anthropic ties each request to whichever organization makes the call, and this covers requests made for end customers, the customers who use Claude through your product or platform. It makes no difference whether those customers ever see the name Claude: their requests still arrive under your organization. User profiles are the feature that lets Anthropic tell each end customer's traffic apart within that organization's traffic.